The time-to-live (TTL) of a Claude prompt cache entry is counted from the start of the request that writes or reads that entry, not from the moment the response finishes. Time spent generating output therefore uses up part of the lifetime. With a 5-minute entry, a response that takes 4 minutes to generate leaves roughly 1 minute in which the next request must begin if it is to find the entry still alive.